**Is a "workflow run" on self-hosted Claude Managed Agents a pipeline that I have to define myself, like a CI job?**

No, the agent writes it. With dynamic workflows, a beta feature, an agent facing a large task writes a script that starts many agents and combines what they return. Your self-hosted Claude Managed Agents server executes that script in the background, and the execution is called a workflow run. An agent asked to review hundreds of documents, for example, might write a script that starts one agent per document. As the operator, you can limit what a run spends, end a run, or turn the feature off.